**Responses of the transparency log that are marked not to be stored**

Checkpoints (signed statements of the log's size and root hash), proofs, verifier keys, partial tiles and errors have one thing in common in the beta Access Transparency transparency log of the Compliance API: each arrives with `Cache-Control: private, no-store`. That value is the rule for everything except content that can never change again. The unchanging content consists of full hash tiles and full entry bundles, and for those the header reads `Cache-Control: private, max-age=604800, immutable`.